**I'm designing a database table to mirror our Claude Enterprise plugin inventory. What comes back when I list plugins?**

On the Claude Enterprise Plugins API, `GET /v1/organizations/plugins` returns an object with a `data` array of plugins and a `next_page` cursor whose value looks like `page_xK9f2LqT7vNw3pRzBd8sHy`. Every entry in `data` carries these fields:

- Identity: `type` (the value `"plugin"`), `id` (prefixed `plugin_`), `name`, `display_name`, `description`
- Versions: `served_version_id`, `served_version_pinned`, `latest_version_id`, `manifest_version`
- Ownership and origin: `owner`, `marketplace_id`, `created_by`
- Installation: `organization_installation_preference`, `organization_installation_preference_inherited`
- Contents: `content_scan`, `components`, `reach`
- Timestamps: `created_at`, `updated_at`

Plan for nested values. For example, `owner` can be `{ "type": "organization" }`, `content_scan` is an object with `status`, `assessment` and `reason`, and `components` is an array of items such as skills and MCP servers.